**Slack defaults in Claude Tag**

An organization's Slack defaults are the broadest level of Claude Tag settings, above the workspace and the channel. They can't be changed through the Claude Tag API, the beta API for Claude Enterprise organizations only. An organization owner changes them in claude.ai, mostly on the **Slack** page of the Claude Tag settings, at https://claude.ai/admin-settings/claude-tag/channels/slack.